Readers of a protocol need to know what is already known about the drug, biologic or device under study. That means laboratory (in vitro) and in vivo nonclinical results with possible clinical significance, earlier clinical research, prior human exposure including use abroad, and clinical pharmacology studies. It also means the key literature and data, cited in Section 11, References, plus the clinical, epidemiological or public health setting, the importance of the trial and any treatment issues or controversies. The clinical-trial-protocol skill's FDA clinical protocol template, in the anthropics/healthcare repository, gathers all of this under Section 2.2, Background.